# Case walkthrough: tracing a pull request back to the person who asked Claude Tag

An engineering lead finds an unfamiliar pull request authored by the Claude GitHub App. Her company runs Claude Tag, which is Claude working in Slack channels on a Team or Enterprise plan, and she wants to know who requested the change.

She first asks an Owner to check the Claude Tag Activity page. It doesn't answer the question, because that page is not a log of every task and requester. The record lives in several places, among them the Slack thread, the work product, and each connected system's audit log.

Her second idea is the Claude organization's audit log, which is read through the Compliance API. That log tracks admin changes such as workspace disconnects, scope removals, and edits by channel managers. It would help if she were asking what a channel manager had changed, but it holds no tasks.

The pull request itself has what she needs. Claude Tag's commits and pull requests link back to the Slack thread, so she follows the link and finds the request, with replies posted by the Claude app.

The request came from a channel, where Claude Tag uses its own service accounts, as it does in group direct messages (DMs). There, an asker can also allow their own connectors for their own request, which is then recorded under their name. A one-to-one DM would have used the asker's claude.ai account, or, for someone without a connected account, Claude Tag's accounts for a limited time.

The thread also links a published artifact. A colleague outside the channel asks her to share it, but there is no share setting to change. Who can open the artifact follows access to the source channel.